**How many tag values fit in one filter?**

*I loop over our 25 cost codes and add each as a project tag filter in one Usage and Cost Analytics API call. It fails. Is there a cap per key?*

The cap is per request: up to 20 project tag values in total, across all keys. Going over returns a `400` error, so 25 is too many.

How the values combine depends on the key. Values for the same key are joined with OR, and different keys with AND:

```
tags[claude_project][cost_code][]=CC-4410
tags[claude_project][cost_code][]=CC-4420
tags[claude_project][team][]=search
```

These three values select usage with either cost code that also has `search` as its team. All of them sit in the URL and can appear in request logs. The feature is in beta (header `analytics-usage-cost-2026-08-24`).